**We're adding a screenshot tool from a third-party MCP server to our Claude app. I figured I'd scan each image in my backend before Claude looks at it. That covers us, right?**

It doesn't. With the MCP connector (the Messages API beta that calls remote MCP servers for you, with images enabled by the `mcp-client-2026-11-21` header), an image from the server reaches Claude before your code gets any chance to inspect it. By the time the response arrives in your backend, Claude has already received the picture.

The ordering matters because an image can contain text written to steer Claude. This attack is called indirect prompt injection. Since you can't screen the image first, the control you have is the choice of servers: connect only MCP servers that you trust.